**Deleting an RBAC Group from a shell**

With a group ID in `RBAC_GROUP_ID` and an API key in `ANTHROPIC_API_KEY`, one command removes an RBAC Group from a Claude Enterprise organization. The key is sent after the word `Bearer` in the `Authorization` header, and the optional `anthropic-version` header is set to `2026-10-21`:

```bash
curl https://api.anthropic.com/v1/organizations/rbac_groups/$RBAC_GROUP_ID -X DELETE -H 'anthropic-version: 2026-10-21' -H "Authorization: Bearer $ANTHROPIC_API_KEY"
```

This calls Delete RBAC Group in the Claude API. Identity-provider groups (source type `"scim"`) are exempt from API deletion as long as a directory is connected.